**Is Claude Opus 4.8 written with a dot or a hyphen when I call it on Google's Agent Platform? And what about the rest of the Opus line?**

Use a hyphen: `claude-opus-4-8`. On Claude Models on Google Cloud (Google managed), the other undated Opus IDs are `claude-opus-5-6`, `claude-opus-5-5`, `claude-opus-5`, `claude-opus-4-7` and `claude-opus-4-6`.

Three older Opus models are deprecated and take a date after an `@` sign. Claude Opus 4.5 is `claude-opus-4-5@20251101`, Claude Opus 4.1 is `claude-opus-4-1@20250805`, and Claude Opus 4 is `claude-opus-4@20250514`.

Claude Opus 5.6 has an extra prerequisite. Your project needs data sharing turned on, or zero data retention approved for that model. Otherwise, requests return a 403 error.